`stats` and `stop` make up the monitoring and control surface for the work queue in a Claude Managed Agents (beta) self-hosted environment, where tools run on your own infrastructure. `stats` reports on the queue of a whole environment, while `stop` ends one work item. Each exists as an SDK method under `client.beta.environments.work`, as a REST endpoint, and as an `ant beta:environments:work` CLI command. Both are control-plane calls that authenticate with `x-api-key`, not the environment key. Issue them from outside the worker host: an organization-scoped API key set on that host is exposed to agent tool calls.